The Lightbringer plugin for Claude, which covers patent and invention management, has five tools for reviews and comments: `list_reviews`, `get_review`, `respond_to_review`, `add_comment`, and `reply_to_comment`. Four more tools fall outside both the review group and the invention group: `search`, `fetch`, `check_task_status`, and `whoami`. Together with its eight invention tools, the plugin lists 17 tools.